A machine learning engineer has drafted one long notebook that covers three separate techniques. Out of habit, she is about to clear every cell's results before submitting it. Both choices run against the notebook rules in the CLAUDE.md of Claude Cookbooks (anthropics/claude-cookbooks).

The first rule is to keep outputs in notebooks. This is intentional, because the outputs serve as demonstration, so she leaves the results in place. The second is one concept per notebook, which means her three techniques belong in separate notebooks. The third is to test that notebooks run top-to-bottom without errors, so she runs each new notebook from its first cell to its last and fixes anything that fails.

For a further look at quality, the repository offers the `/notebook-review` slash command, available in Claude Code and CI, which reviews notebook quality.